An agent at a weather-data reseller reformats sensor logs, a task that calls for little or no contact with the outside internet. The developer setting it up in Terraform wants its environment to begin closed and open only where the work demands.

In the Anthropic Terraform provider, which is in beta, a Claude Managed Agents environment is an `anthropic_beta_environment`, and restricted network access is the `limited` option under `networking`:

```hcl
resource "anthropic_beta_environment" "logs" {
  name   = "sensor-log-env"
  config = { cloud = { networking = { limited = {} } } }
}
```

The nesting runs `config`, `cloud`, `networking`, `limited`, with an empty object at the end. Three options loosen the restriction: `allowed_hosts`, `allow_package_managers` and `allow_mcp_servers`. Each is added only when the job needs it, so the developer leaves all three out for now and revisits them if the log task grows.